Before launching sandboxed research agents for its clients, a market-intelligence firm checks that each client has a Claude credential that can charge only that client. One long-standing client has none on file.

The firm uses Linked billing, part of Claude Platform OAuth, a Beta Service whose behavior can change. In Linked billing, the credential limited to one customer is that customer's OAuth access token, returned by the code exchange when the customer is linked. The exception is a customer who approved only the deprecated scope: that customer has no access token of their own, so there is nothing to hand to their sandbox.

The firm should check what the client approved. The per-customer setup also relies on a refresh token to renew access, which requires **Offline access** to be on for the app and the customer to have approved `billing:attribution offline_access`.